**Any way to make Claude Code refuse a tool call instead of sitting on a permission prompt?**

Yes. Claude Code 2.1.319 added the `permissions.denyInsteadOfPrompting` setting for this. Normally, some tool calls stop and wait for you to answer a permission prompt. With this setting, a tool call that would have waited on such a prompt is denied, and the turn continues rather than stalling until someone responds. It applies in terminal sessions, in subagents and in teammates. Keep in mind that the call is refused, not approved: the setting removes the wait by saying no.